**The `resource` field in MCP Protected Resource Metadata**

`resource` identifies the MCP server in its Protected Resource Metadata (PRM) document, the JSON that lists trusted authorization servers in Model Context Protocol (MCP) authorization, version 2026-07-28, for HTTP-based transports. Set it to the exact URL that clients connect to. RFC 9728 Section 3.3 says clients must not use a document whose `resource` doesn't match.

```json
{
  "resource": "https://your-server.com/mcp",
  "authorization_servers": ["https://auth.your-server.com"],
  "scopes_supported": ["mcp:tools"]
}
```